**MCP tool helpers and cache diagnostics for Java developers**

Helpers for working with Model Context Protocol (MCP) tools from Java first shipped on 2026-05-13. Support for cache diagnostics, a beta feature, shipped with them, and so did the Claude Managed Agents search result block types named `BetaManagedAgentsSearchResultBlock`. The Anthropic Java SDK release that held these additions was 2.32.0.